**Q: I'm on TypeScript Agent SDK v0.3.290 and importing from `/core` works, but `prewarm()` and `getSessionInfo()` aren't exported there. Did I misconfigure something?**

Your version is too old for those two exports. The `@anthropic-ai/claude-agent-sdk/core` entry itself needs v0.3.282 or later, which v0.3.290 meets, but several of its exports need later releases:

| Export from `/core` | Minimum Agent SDK version |
| :- | :- |
| `prewarm()` (alpha) | v0.3.314 |
| `getSessionInfo()` | v0.3.326 |
| Alpha functions for session forks, Remote Control and usage stats | v0.3.354 |

To import both `prewarm()` and `getSessionInfo()` from `/core`, upgrade the TypeScript Agent SDK to v0.3.326 or later. If you also want the session fork, Remote Control or usage stats functions there, go to v0.3.354 or later. Those functions and `prewarm()` are alpha.